A speechwriting tool saves whatever Claude returns into a draft table. After the team enabled continuation for long keynotes, one saved draft turned out to hold only a thinking block, and the half-written speech seemed to have vanished.

The text was in a different field. With Resumable Messages, the beta Claude API feature behind the `resumption-2026-10-08` header, a paused response divides its output:

- `content` contains the blocks that finished, here the `thinking` block.
- `incomplete_content` contains the unfinished output, such as an `incomplete_text` item with the partial speech.
- `stop_details.resumption` has the type `available` and carries the resumption token, which stands for the incomplete block.

In this case `stop_reason` was `max_tokens`. The tool should keep the blocks from `content` and the token, then send both in the next request. The `incomplete_text` item is not sent back.